Marisa leads a small team that maintains a company's order-tracking application. The app is built on a DevExpress framework, and her developers want Claude to have guidance specific to that framework when they ask about validation rules, reports or slow screens.

Dx Xaf, a plugin listed in the Claude marketplace, is made for this work. It provides skills for DevExpress XAF, short for eXpressApp Framework. The listing names eleven areas: business model, business logic, controllers, views, editors, filtering, appearance, validation, security, reports, and performance. Those skills apply to both EF Core and XPO, so the plugin fits Marisa's team whether the application is built on one or the other.

To get it, Marisa opens the listing at https://claude.com/marketplace/plugins/dx-xaf and selects "Add to Claude."